A developer at an education nonprofit has cloned Anthropic's k12-teacher-skills repository from GitHub and wants to find where the instructions for adapting a fractions lesson to different levels of students are kept. She expects math to have its own guidance but does not know which file to open.

The file is `plugin/skills/k12-lesson-differentiation/references/math.md`, titled "Math — differentiation pedagogy". It is loaded by the `k12-lesson-differentiation` skill when the subject is math. That skill, one of four included with Claude for Teachers, adapts an existing lesson into below, at and above proficiency-level versions. The math file covers identifying the original lesson and curriculum, grounding in standards, and a set of differentiation rules numbered from R1. Its instruction about those rules is plain: "Apply all eight rules to every differentiated lesson." None of the eight is presented as optional for a given lesson.